Stock-based compensation is the one term separating two statements of the retained earnings roll-forward. In the fuller version, ending retained earnings equal the beginning balance plus net income plus stock-based compensation minus dividends. In the shorter version, written `Prior RE + Net Income - Dividends = Ending RE`, that compensation line is absent. Both versions are in the same document: the fuller one is the retained earnings schedule and the shorter one is a core linkage in `formulas.md`, belonging to the 3-statement-model skill in Anthropic's anthropics/financial-services repository.